A contributor who wants to add a cache must first have measured the cost and must put the number in the pull request. One who extracts a helper moves all existing callers over in that same PR, while a helper with a single caller gets inlined. New siblings match existing ones, shared helpers are extended instead of duplicated in a feature's folder, and names reflect meaning rather than construction. What a reader came for sits at the top of a file, above the small internal helpers. All of these are design rules from the `CLAUDE.md` in anthropic-sdk-rust.